At https://platform.claude.com/docs/en/about-claude/models/model-ids-and-versions sits the Claude Platform page titled "Model IDs and versioning". Its job is to explain the workings of model IDs, of aliases and of pinned snapshots for Claude models. A model ID is the string that identifies a model on a platform; for Claude Opus 4.8 on Microsoft Foundry, for example, the ID is `claude-opus-4-8`.